Belvo MCP, a connector in the Claude marketplace that lets Claude use a person's own financial information, has six open finance tools. All of their names start with `open_finance_`. Five have `list` in the name and one has `search`, and transactions are the only subject that appears in two tool names.

```
open_finance_list_accounts
open_finance_list_bills
open_finance_list_investments
open_finance_list_owners
open_finance_list_transactions
open_finance_search_transactions
```